**Q: What do I need before setting up Zoom Video SDK recordings to go to my own bucket?**

Three things are required for Zoom Video SDK BYOS (Bring Your Own Storage), the feature that saves cloud recordings directly to Amazon S3. First, you need a Video SDK account with the Cloud Recording add-on plan; Universal Credit plans already include it. Second, you need an AWS account with administrator access. Third, you need an Amazon S3 bucket.

Creating that bucket is the first setup step in the BYOS guide of the Zoom plugin for Claude, which says to make it a private bucket with "Block all public access" enabled.